Separate prompt lines for over-structured PR descriptions, line-narrating comments, long root-cause write-ups and surveys of options that go unused are unnecessary with Claude Fable 5. All four can appear when the model is un-steered, meaning given no instruction on the matter, and especially at higher effort. A short request for brevity is equally effective. The reason is the model's strong instruction following, which lets a brief instruction steer most behaviors, though not necessarily all.